Before following a single metric over time, the merchant agent in Anthropic's anthropics/commerce-agents repository needs context: the period's headline figures, the prior period with `compare_to` and the change percentages, and the alert counts against which later figures are read. The `performance-insights` skill therefore sets an order of reads. The agent starts with `get_business_snapshot` for the period in question, then uses `query_metrics` for one metric's series, restricting it to a segment if only part of the operation is at issue.